Saving each batched Claude answer as a string under its request ID takes a loop and a type assertion in Go. Only blocks that pass the `anthropic.TextBlock` check contribute text, and the `ok` test skips the others.

```go
switch r := result.Result.AsAny().(type) {
case anthropic.MessageBatchSucceededResult:
    for _, block := range r.Message.Content {
        if text, ok := block.AsAny().(anthropic.TextBlock); ok {
            answers[result.CustomID] += text.Text
        }
    }
}
```

The response being read is `r.Message`, carried by `anthropic.MessageBatchSucceededResult` in the Go SDK for the Message Batches API.